A marketing lead running a six-month campaign wants one page she can check every Monday and trust. She may be the only person who ever opens it, and she wonders what it needs to stay reliable.

The Claude Code team calls this a living artifact, an artifact being anything Claude makes for you. In the team's comparison, from Kevin Martin's December 16, 2026 claude.com article, a living artifact supports ongoing work like a project or product launch, and someone comes back to it on an ongoing basis, even if only you. Its data is live through Claude Data or refreshed by a routine (a task Claude runs on a schedule), with the last refresh time shown. Upkeep falls to a named owner or a routine. It ends when the initiative it supported ends. The team's examples are a program or project tracker, a standing dashboard, and a reference page.